Government departments with an AWS environment that they already trust were told by Anthropic that they could learn how Claude Managed Agents can run in that environment. The explanation was planned as one of the learning points of a webinar for departments that access Claude through their cloud provider. That webinar, set for January 20, 2027, from 3:00 to 4:00 PM GMT, carried the title "Best Practices for Government: Expanding Claude Across Your Department".